A junior developer building an admin dashboard assumed that asking for the company's Claude groups would return a bare list. Her loop over the response fails because she is iterating over an object.

The response of List Compliance Groups in the Claude API (`GET /v1/compliance/groups`) wraps the list. It has three top-level fields:

- `data`: an array of group objects.
- `has_more`: a boolean saying whether more records exist beyond this result set.
- `next_page`: a string token for the next request's `page` parameter, or null.

```json
{
  "data": [],
  "has_more": false,
  "next_page": null
}
```

The JSON above illustrates only the shape, with no groups in it. Her loop should run over `data`, and her type for `next_page` has to allow null as well as a string.